A person on Claude Free, Claude Pro or Claude Max who wants to adjust privacy choices related to model improvement can do so, because these choices are changeable. The controls are called model improvement privacy settings. For instructions on changing them, Anthropic provides an article among the Consumers articles of its Privacy Center at privacy.claude.com.